"What are the steps between an empty folder and an assistant we have actually tested?" asks the engineering lead at a ski rental company while planning the quarter. The Claude Code plugin that ships with Claude for commerce, the open-source blueprint for shopping and merchant agents, has four commands that span that distance:

- `/scaffold-commerce-agent` interviews the team about its stack and scaffolds a shopping agent, a merchant agent, or both.
- `/add-commerce-flow` adds a single flow to an existing agent.
- `/author-commerce-evals` builds an eval suite, including a replay gate for CI.
- `/review-commerce-agent` compares an agent already in operation with the reference and converts selected parts.

With no agent yet, the rental company would scaffold first, add flows one at a time, and build the evals. The review command applies to a team that already runs an agent.